# How to keep Python state across code execution requests

REPL state persistence in the Claude Messages API (`POST /v1/messages`) means that the Python interpreter's state, such as variable bindings, survives from one request to the next. Three conditions govern it.

**1. Choose a tool version that has it.** The code execution tool is an entry in the `tools` array named `code_execution`, with one of four versioned types: `code_execution_20250522`, `code_execution_20250825`, `code_execution_20260120` or `code_execution_20260521`. REPL state persistence is what `code_execution_20260120` adds to `code_execution_20250825`, and `code_execution_20260521` includes it as well. A request on the 20250825 version changes only its `type`:

```json
{ "type": "code_execution_20260120", "name": "code_execution" }
```

**2. Use programmatic tool calling.** Persistence applies with programmatic tool calling, so selecting the newer type is not the only requirement.

**3. Reuse the container.** State persists across requests that share a container. The optional `container` body parameter is the container identifier for reuse across requests, and it accepts either a string or an object with an `id`:

```json
{ "container": "<container id>" }
```

**Review `allowed_callers` after a version change.** Custom, bash and code execution definitions can carry this optional array, and three of its four values name code execution versions: `"code_execution_20250825"`, `"code_execution_20260120"` and `"code_execution_20260521"`. The fourth value is `"direct"`. On a tool definition the field looks like this:

```json
{ "allowed_callers": ["direct", "code_execution_20260120"] }
```